A research director at a small brokerage watches her team repeat the same three jobs every quarter. Someone reads the call transcript and the company's filings, someone else revises the spreadsheet of forecasts, and a third person writes up the results for clients. She wants to know whether any add-on for Claude follows that whole sequence.

Earnings Reviewer, a plugin in the Claude marketplace, is listed for this sequence. Its listing sums up the workflow in one line: "Earnings call and filings to model update to note draft." The earnings call and the filings are the inputs, the updated financial model is the middle step, and a draft note is the output. The listing is at claude.com/marketplace/plugins/earnings-reviewer, where an "Add to Claude" link opens in a new tab.